**Writing a PR checklist for our Fable 5.2 service. What has to be present for the server to fall back after a refusal?**

Check three items, because server-side refusal fallback for Claude Fable 5.2 (`claude-fable-5-2`) needs all of them on the same request:

1. The request includes the `fallbacks` parameter.
2. The request carries the beta header `server-side-fallback-2026-07-01`.
3. The request goes through the beta messages call, which is `$client->beta->messages->create()` in the PHP SDK.

Reviewers should also confirm the model named inside `fallbacks`, which is `claude-opus-4-8`. In PHP, the header travels through the `betas:` argument. Fallbacks are opt-in on the Claude API, so a refused request without them simply stops. This checklist applies to providers that support server-side fallbacks.